"Hurry up" is the line a developer has been pasting at the top of an insurance-plan comparison agent's instructions, with no measurements behind the wording or the position. Anthropic measured one specific sentence with Claude Opus 5.5 on the Claude API, paired with an elapsed-time clock such as `[elapsed 252s]` added before every request. The sentence belongs in the agent's first `user` message, at the end of the task, after a blank line:

```text
Compare these four pet insurance plans for a senior dog.

Time matters here: do not spend time that can be avoided, and the earlier a correct result is obtained, the better.
```

The system prompt is left as it was. The measured runs used this exact wording, so copying it keeps the setup comparable. The pair can cost quality: a single agent scored 4.1 points lower on the DRACO deep-research benchmark.